**To check that my plugin's own files are in place before a command runs, I assume I need `allowed-tools: Bash(*)`. Correct?**

No. The plugin resource validation pattern in the plugin-dev plugin's command-development reference uses the narrower `allowed-tools: Bash(test:*)`, and every check in it is a `test` call. It looks under `${CLAUDE_PLUGIN_ROOT}`, the variable that resolves to the Claude Code plugin's directory, with `test -f` for a config file, `test -d` for a scripts directory and `test -x` for an executable tool.

```markdown
---
description: Run analysis with plugin tools
allowed-tools: Bash(test:*)
---

Validate plugin setup:
- Config exists: !`test -f ${CLAUDE_PLUGIN_ROOT}/config.json && echo "✓" || echo "✗"`
- Scripts exist: !`test -d ${CLAUDE_PLUGIN_ROOT}/scripts && echo "✓" || echo "✗"`
- Tools available: !`test -x ${CLAUDE_PLUGIN_ROOT}/bin/analyze && echo "✓" || echo "✗"`

If all checks pass, proceed with analysis.
Otherwise, report missing components and installation steps.
```

Analysis proceeds only when all three checks pass. Otherwise the command reports the missing components and installation steps.